Both sides of a Model Context Protocol (MCP) connection that carries Agent Skills have conformance scenarios: some exercise the client and others exercise the server. An implementer of the Skills Extension (SEP-2640, created 2026-04-23), which serves skill directories as MCP resources, can find those scenarios in pull request conformance#330. That same pull request supplies the SEP traceability file for the proposal, which is named `sep-2640.yaml`.